**Q: Where does Anthropic's skills repo on GitHub credit the outside software it might ship with?**

The anthropics/skills repository, which holds Anthropic's implementation of skills for Claude, includes a file named `THIRD_PARTY_NOTICES.md`. It opens by stating that it sets forth attribution notices for third-party software that may be contained in portions of the product. The file is organized by license: each heading names a license, lists the components under it with their versions and copyright lines, and then reproduces the license's text. The first two groups are the BSD 2-Clause License, covering imageio and imageio-ffmpeg, and the GNU General Public License v3.0, covering FFmpeg.